Priya runs a small translation business and has just connected a bot to Claude Code with the Telegram plugin (`telegram@claude-plugins-official`). She wants to check who is allowed to message the bot, but she cannot find any settings file and wonders whether the bot is wide open.

The plugin keeps its access and delivery configuration in one place:

```
~/.claude/channels/telegram/access.json
```

A missing file is not an open door. An absent `access.json` is equivalent to the `pairing` policy with empty lists, so the first direct message (DM) triggers pairing. In pairing, the bot replies with a 6-character code and drops the message. Priya approves the sender from her Claude Code session, using the code the bot sent:

```
/telegram:access pair a4f91c
```

After approval, that sender's messages pass through to her session.